`Bedrock\Client::withApiKey` in the Anthropic PHP SDK creates a client for Claude on Amazon Bedrock that authenticates with a bearer token instead of AWS credentials. Its first argument is the token and its second is the AWS region. Add `use Anthropic\Bedrock;` beforehand, then send requests through `$client->messages->create` with the named arguments `maxTokens`, `messages` and `model`.

```php
<?php

use Anthropic\Bedrock;

$client = Bedrock\Client::withApiKey('your-bearer-token', 'us-west-2');

$message = $client->messages->create(
    maxTokens: 1024,
    messages: [
        ['role' => 'user', 'content' => 'Hello!']
    ],
    model: 'us.anthropic.claude-opus-4-6-v1',
);
echo $message->content[0]->text;
```